Rule 11 sanctions have resulted from fabricated or misquoted citations in filed briefs, and that warning accompanies drafts from Anthropic's brief-drafting skill. Because an AI model produced the citations and none has been checked against a primary source, the reviewing attorney is asked to confirm accuracy, good-law status and subsequent history for each case, statute and regulation, using Westlaw, CourtListener or a firm research platform. The caution sits in the Drafting Notes, the cover note for the reviewer that brief-section-drafter (claude-for-legal repository, litigation-legal plugin) places ahead of a draft.